**Q: To accept or reject a connector request in Rust, do I call `update` with some status value?**

No. In the Anthropic Rust SDK, the beta accessor `client.beta().organization().connector_requests()` has no `update` method. It gives each decision a method of its own.

Accept a request with `approve(ConnectorRequestApproveParams)`, which sends `POST /v1/organizations/connector_requests/{directory_connector_id}/approve`. Reject it with `deny(ConnectorRequestDenyParams)`, which sends `POST /v1/organizations/connector_requests/{directory_connector_id}/deny`. Both paths identify the request by `directory_connector_id`, and awaiting either call returns a `BetaConnectorRequest`.

```rust
// approve_params: ConnectorRequestApproveParams
client.beta().organization().connector_requests().approve(approve_params).await

// deny_params: ConnectorRequestDenyParams
client.beta().organization().connector_requests().deny(deny_params).await
```